**Checking that your machine can isolate Code tab sessions**

Before relying on isolated worktree sessions in the Claude Desktop Code tab, confirm that the tool behind them is present. Open Terminal, type `git --version`, and look for a version number in the output; seeing one confirms the installation. On most Macs it is there already. That tool is Git, which session isolation depends on, and it can be downloaded from git-scm.com/downloads.